**Q: Where do On-Call Kit replay results get written, and in what form?**

They go in `eval/replay-results.md`, and writing that file is the final step of the replay protocol that Anthropic's On-Call Kit uses to grade its playbooks against resolved incidents. The file holds a table giving the incident, its grade, one line explaining why, and a link. Failing grades need more than a table row. Each ❌ (Wrong: wrong root cause or routing) and each 🚫 (Harmful: a fix that would have made things worse, or a wrong paging decision) must come with the playbook amendment that would have prevented it, written as a concrete proposed diff.